The `video` block in the example `mediaParams` object defines the video stream for Zoom RTMS. `mediaParams` is the complete media configuration shown by the partner-built Zoom plugin in Anthropic's knowledge-work-plugins repository. The block has four fields: `codec: 7` selects H.264, `resolution: 2` selects HD 720p, `fps: 25` sets the frame rate, and `data_opt: 3` selects the single active speaker.

```javascript
video: {
  codec: 7,         // H.264
  resolution: 2,    // HD 720p
  fps: 25,
  data_opt: 3       // Single active speaker
}
```